Nadia built a convenient environment for her team's automation. It holds broad credentials, and its setup script installs all of the repository's dependencies. Now she wants Claude to repair failing upgrades from `dependabot[bot]`, and reusing that environment looks easiest.

PR Steward can start by itself on a listed bot's pull request when a check fails, and can run installs, builds, and tests there. Before listing the bot in `.claude/skills/steward/SKILL.md`, Nadia should limit PR Steward's environment and credentials to what it needs to build and test her code.

The setup script deserves particular attention. An environment's setup script can run on the pull request's branch before Claude Code launches. Because hers installs the repository's dependencies, the updated dependency's code can run before PR Steward starts work. Nadia removes the credentials that building and testing don't require, and then lists the bot.